**List RBAC Groups and Get RBAC Group (Claude API, beta)**

List RBAC Groups and Get RBAC Group are the two beta Claude API endpoints for reading groups in a Claude Enterprise tenant. Both use GET. List RBAC Groups returns the tenant's RBAC Groups, while Get RBAC Group retrieves a single one, identified by the `rbac_group_id` placed in the path.

```
GET /v1/organizations/rbac_groups
GET /v1/organizations/rbac_groups/{rbac_group_id}
```